**Webhooks or polling when connecting Claude to another system**

*Q: We're hooking a Claude-based service into an existing system. A colleague insists webhooks are simply better. Is there any case for having our side fetch the work instead?*

Each side has a cost. The evaluation set in the Claude Cookbook's Retrieval Augmented Generation guide (July 2, 2024) names two main integration approaches, push-based and pull-based. Push-based integration uses webhooks and is the more scalable of the two, which supports your colleague's view, but it exposes a public endpoint, and that has security implications. Pull-based integration, where your service does the fetching, is easier to implement, though less efficient because it makes unnecessary calls to the system. Choose push when scalability matters most and you can handle the endpoint's security, and pull when a simpler build outweighs the wasted calls.